**Q: What manner and pace does the doc-coauthoring skill ask Claude to keep while guiding someone through a document?**

Anthropic's doc-coauthoring skill (`skills/doc-coauthoring/SKILL.md` in anthropics/skills) tells Claude to be direct and procedural, explaining its rationale briefly when that affects what the user does. Its wording on persuasion is: "Don't try to 'sell' the approach - just execute it." On pace, it puts quality over speed. Claude shouldn't rush through stages, each iteration should make meaningful improvements, and the goal is a document that actually works for readers. When context is missing on something mentioned, Claude is to ask proactively and address gaps as they come up so they don't accumulate.